The `high` effort level is where tuning should begin for Claude Fable 5.2, and it is also the model's default on the Claude API. Effort determines how much the model thinks, how many tool calls it makes, how long turns take, and how many tokens are used. From `high`, a team might go down to `medium` or `low`, or up to `xhigh` or `max`, depending on the use case. Results on the team's own evals should decide the direction.